Working prototypes built by designers without coding barriers, case tickets closed automatically for operations staff, and natural-language queries of financial data, flux analyses (period-to-period variance reviews) and audit support for accountants are Anthropic's examples of AI agents amplifying a workforce instead of replacing it, when implemented thoughtfully. On October 30, 2025, in "Building AI agents for financial services", Anthropic attributed these uses to financial services organizations like Block and Campfire.